**Which field in a Claude API response shows that the prompt cache is being read? And is watching that field the whole check?**

The field is `cache_read_input_tokens`, and in a working setup it should be nonzero. It is one of three items in a quick prompt-caching health check:

1. Cache breakpoints are set.
2. The cached prefix, meaning the part of the prompt being cached, contains no dynamic content.
3. `cache_read_input_tokens` is nonzero in responses.

The first two items are about how your requests are built, and the third is what the responses tell you. Caching tends to fail through silent invalidation, so look at all three. During a cost-reduction search, repeat the check after every model or effort decision instead of treating it as a one-time setup task.